Zero data retention (ZDR) offered to end customers, meaning the customers of a company that builds on Claude, has a different scope on each platform:

- **Claude Platform:** a workspace.
- **Claude Platform on AWS:** a workspace.
- **Claude Models on Google Cloud (Anthropic managed):** a workspace.
- **Amazon Bedrock:** a whole AWS account, with setup done for each account that serves end customers.
- **Claude Models on Google Cloud (Google managed):** it can cover a whole Google Cloud project.
- **Microsoft Foundry:** it can cover a whole subscription.